Every week, a regional sales manager describes the same criteria to Claude to pick out the accounts she follows. She would like to stop rebuilding the list.

The Common Room plugin's watchlist skill addresses this while it defines the watchlist. When the list is defined by filters, Claude offers to save it as a segment, a group of contacts or organizations in Common Room, using commonroom_create_segment. Saving it does two things: the list stays current, and later runs start from it.

The segment is created only with the seller's approval, so the manager sees an offer first and decides. When a saved watchlist segment already exists, the skill tells Claude to reuse it. Her next run would therefore start from the segment she approved.